When an application streams responses from the Claude API, users begin seeing output before the whole answer is finished, so the delay before anything is generated deserves its own measurement. The clock starts when the prompt is sent and stops when the model produces the response's first token. That metric is time to first token, abbreviated TTFT.